**Edit access and comments in Claude Slides**

Edit access to a Claude Slides deck gives a teammate two ways to change it. A manager or sales engineer can alter a slide personally, or leave a comment that asks Claude to make the change. Claude may not respond to a comment. In that case, copy the comment and paste it into the chat where the deck was built. Teammates get this access only after the deck has been shared with them.